The plugin-dev frontmatter reference matches each value of a Claude Code slash command's `model` field to a kind of task. It recommends `haiku` for simple, formulaic, low-complexity or frequently invoked commands and for those needing fast execution, such as formatting a code file. It recommends `sonnet` for standard commands that balance speed and quality, such as reviewing code changes. It recommends `opus` for complex analysis, architectural decisions, deep code understanding and critical tasks, such as analyzing system architecture.

```yaml
---
description: Analyze system architecture
model: opus
---
```